Two settings, `dispatcher.retentionDays` and `CMA_SANDBOX_WORKSPACE_KEEP`, hold the idle cleanup limit in self-hosted Claude Managed Agents, after which an idle session's `/workspace` files are deleted. The first belongs to Kubernetes sandbox values files and the second to the Docker Compose `.env`. For a rollback, write down the new release's value and then set the limit to `0`. On Kubernetes, edit each old and new sandbox values file that sets it. On Docker Compose, both `.env` files get this line:

```bash
CMA_SANDBOX_WORKSPACE_KEEP=0
```